**Worst case, what happens when Claude prompt caching quits on a live service? Do calls start failing?**

Calls keep succeeding, and the bill goes up. The Claude API raises no error when a prompt stops matching its cached prefix, and nothing else announces the change. That silence makes it the costliest caching failure in production, since alerts built on failed requests have nothing to react to.

The response's `usage` fields are the only ground truth for whether caching is effective. `cache_read_input_tokens` shows what was served from cache, `cache_creation_input_tokens` shows what was written, and `input_tokens` shows what was processed at full price. Put monitoring on those fields, or add an integration test asserting that a second identical request has `cache_read_input_tokens > 0`.